**Can I pass an email address to the Claude API's Get User endpoint?**

*I assumed I could put `?email=jane@example.com` on the URL, or drop the email into the path. What does it actually expect?*

It expects the user's ID. Get User, the Claude API endpoint that retrieves a member of your organization, is `GET /v1/organizations/users/{user_id}`, and it takes one path parameter: `user_id`, a string holding the ID of the User you want. That value goes directly into the URL path, as the last segment:

```
GET /v1/organizations/users/user_01WxYzAbCdEfGhJkMnPqRsTu
```

The email address appears on the other side of the exchange. An example response for this endpoint includes an `email` field alongside the member's `id` and `name`, but the lookup itself is keyed on `user_id`.